**Q: I want to show the agent's reasoning in my fork of the Chat SDK × Managed Agents quickstart. The `agent.thinking` event contains that text, doesn't it?**

It doesn't. According to the quickstart in anthropics/claude-quickstarts, the Claude Managed Agents `agent.thinking` event is start-only: it says that the model is reasoning, not what the model is reasoning about.

The quickstart still uses the event as a progress signal. Its bridge code reports `agent.thinking` through the `TurnHooks.activity` callback, alongside events such as `agent.tool_use` and `agent.tool_result`, into the live activity feed that the page follows while a turn runs.